A colleague tells Priya, who builds a Java customer-chat service, that a message request can state a speed and that the response reports one back. She searches her Anthropic Java SDK 2.72.0 classes for Messages and finds neither, so she starts sketching a hand-built HTTP call.

She only needs a newer library. Version 2.73.0 of the Anthropic Java SDK, released on 2026-10-15, added the `speed` parameter to Messages and added `usage.speed`, the matching field in the usage data.

Two more changes shipped in 2.73.0. The thinking types listed in model capabilities gained `between_tools`. The API also began returning a Console organization's usage-tier spend cap as a spend limit. That limit is read-only, so if Priya's admin scripts go through spend limits, they can read this one but should not try to change it.